At the insurance technology company where Chen works as a program manager, teams have their own vocabulary for planning and their own extra fields on tasks. She asks whether an AI assistant has any way to look up those local terms and fields, both for a single team's area and for the cross-product view.

The company plans in Craft.io, a product management platform that organizes work in workspaces and portfolios. Its MCP (Model Context Protocol) server for Claude, listed in the Claude marketplace, has portfolio tools that include:

```
get_portfolio_fields
get_portfolio_item
get_portfolio_terminology
```

Its workspace tools include:

```
get_workspace_custom_fields
get_workspace_terminology
```

A terminology tool appears at both levels, `get_portfolio_terminology` and `get_workspace_terminology`, which matches Chen's question about vocabulary. For fields, the names are `get_portfolio_fields` and `get_workspace_custom_fields`. The portfolio group also has `get_portfolio_item`.